"Asking CAISey" is a set of rules in Anthropic's Claude for Financial Advisors plugin for reads that query CAISey, the assistant of CAIS. It covers three things: how to word each question, which thread the question goes in, and what to do with the answers only CAISey gives. The rest of a read follows the read's own instructions, including the fields it fills, the status it returns and how it quotes what CAISey does not hold.